**Bare tier aliases in `inferenceModels`**

A bare tier alias, such as `sonnet`, names a Claude tier in the `inferenceModels` list of Claude Desktop on third-party (3P) without giving a full model ID. The app can't resolve such an alias without model discovery, which is its call to the LLM gateway's `GET /v1/models` endpoint. For that reason, an `inferenceModels` list that contains even one bare alias keeps discovery on, and the app goes on calling the gateway for its models.